On Claude Sonnet 5.6, `low` effort is the starting point for reducing thinking. Effort is the Claude API setting that guides how deeply Claude reasons, and for this model it comes before any change to the prompt. If Claude Sonnet 5.6 still thinks more than the application wants at `low`, the next move is to add the prompt that Anthropic tested on that specific model.